**Projects and Skills in the Claude apps: information and process**

The Claude apps offer two features for giving Claude more context, and each does a different job. A Project is a knowledge hub that holds reference materials such as project specs, meeting notes and research documents. A Skill is a folder of instructions, scripts and resources that Claude loads dynamically to handle a specialized task in a repeatable way.

Their purposes follow from those definitions. A Project exists to store knowledge that Claude references. A Skill exists to define a process that Claude executes: the steps, their order and the methodology to follow each time. The two are complements. The Project supplies the *what*, which is information, and the Skill supplies the *how*, which is process.

Persistence separates them further. Knowledge placed in a Project is available across all chats in that Project, so a research document uploaded once can inform every conversation held there. A Skill's instructions are applied when the Skill is invoked, which Claude does automatically when a request is relevant to it.

Projects are best for three needs: long-term context, reference materials and team collaboration. A person who wants Claude to draw on the same meeting notes over many conversations has an information need, and a Project meets it. Someone who wants meeting notes structured in one specific format every time has a process need, which calls for a Skill.

Skills are available on all plans, but they require Code execution and file creation to be enabled, because they run in Claude's secure sandboxed computing environment.